Users of a home-renovation planner often add a thought while the assistant is still working: "also price the tile," then "and keep it under the old quote." The developer built a holding list that releases each note only after the assistant stops. Claude Managed Agents has queuing built in. Events can be sent to a session, a stateful interaction with an agent, while its status is `running` or `idle`. Messages are queued and processed in order, so the tile note is handled before the quote note. The app can send each `user.message` as it is typed, with exceptions. A session waiting on the client (`stop_reason: requires_action`) or paused at its budget (`budget_reached`) accepts only events that resolve work in progress, though with async tools a session waiting on the client usually accepts a `user.message` too.